**Handover memo: the Ruby prototype is being rebuilt**

To the engineers taking over the Managed Agents integration on Claude Platform:

Our prototype uses the Anthropic Ruby SDK. The production version will be written in Go, and two other groups have asked about C# and Rust clients. Managed Agents support is beta in all of these SDKs. Here is what carries over and what changes.

The Ruby code touches two namespaces:

```ruby
client.beta.agents
client.beta.sessions
```

The first handles agents and the second handles sessions. Python and TypeScript spell both namespaces identically, so colleagues who know those SDKs will recognize them at once.

Go won't accept the lowercase spelling. Its entry point for agents is:

```go
client.Beta.Agents
```

When you write the Go event handling, look for names that start with `BetaManagedAgents`, since that prefix marks the event types in the Go SDK. Take the exact method signatures from the Go repository.

For the Rust group, agents are at `client.beta().agents()`, the same shape that Java uses. The method signatures are collected in `api.md` in the Rust SDK's repository, and the Managed Agents types there carry the `BetaManagedAgents*` prefix.

For the C# group, the SDK is delivered as a NuGet package, and its Managed Agents types are also named `BetaManagedAgents*`.

Someone mentioned a possible PHP admin page. If it happens, the path is `$client->beta->agents`, and in that SDK the `BetaManagedAgents*` names belong to params. Should Java come up, expect classes and builders, with the same prefix in use.